An SEO audit tool has Claude review the pages that agency staff paste in. Most load fine, but three are refused even though they open in a browser: a staging site on the office network, a competitor's page, and a site the company once blocked.

All three can produce `url_not_allowed` from the web fetch tool in the Claude API. The code covers these causes:

* Domain filtering rules, which include the tool's `allowed_domains` and `blocked_domains` and also your organization's settings
* Anthropic-side restrictions, such as private addresses and `robots.txt`
* URLs that appear to contain a credential you did not provide

The staging site fits the private address restriction, the competitor may disallow fetching in `robots.txt`, and the third matches a domain rule. Checking the request's domain lists alone can miss the cause, so the organization's settings need a look as well.